Enterprise Frontier Safeguards (EFS) is offered on Claude Platform as a beta, and a customer uses it under the agreement it has with Anthropic. Examples of that agreement are the Internal use only terms, the Commercial Terms of Service and the Service Specific Terms. EFS has no fee from Anthropic. Costs still arise, since the customer's cloud provider charges for storage, for reads and writes, for key operations, and for network transfer where that applies.